**Minimum scope to attach a plugin to a Claude Tag Bundle?**

Only `write:claude_tag`, on an Enterprise Admin API key. With it, this Python call to the Claude Tag API (beta, Claude Enterprise only) sets the plugins of a Bundle, which supplies Claude's tools in Slack:

```python
client = anthropic.Anthropic()

client.beta.organization.claude_tag.bundles.plugins.update(
    "capp_011CZkZjLP1cWxj5EtMmdgbq",
    plugin_ids=["plugin_01Hq3vX8kZcN2mB7pR4tY9wL", "plugin_01Mr2wP7sU3aJ8vX5cY6nS9t"],
)
```

Adding a plugin means adding code to Claude's sessions, so keep the number of people holding that key small.

The update replaces the entire list and removes any plugin you omit. Build it from a fresh read, which takes `read:claude_tag`. Finding your organization's plugin IDs takes `read:plugins`.